**`examples/organization-specific-scan-instructions.txt`**

`examples/organization-specific-scan-instructions.txt` is the example file that the custom security scan instructions documentation in the anthropics/claude-code-security-review repository points readers to. According to that documentation, it is an example set of instructions that customizes Claude Code to look for industry-specific security weaknesses. These include compliance checks (GDPR, HIPAA, PCI DSS), financial services security, and e-commerce specific issues.